Noor manages internal tools at a design agency where colleagues tag Claude in a project channel. To track that usage, she edited the variables and allowed domains of a cloud environment she uses for her own Claude Code work. Her sessions report data, but the channel stays silent.

Telemetry variables on a cloud environment configure only the sessions that run in it, and the channel runs elsewhere. For Claude Tag channels, the network allowlist change and any environment-variable changes go on the shared environment that is set as the organization's default or pinned to the channel.

On that shared, Anthropic-hosted environment, Noor sets `CLAUDE_CODE_ENABLE_TELEMETRY` and the `OTEL_*` variables for OpenTelemetry export, leaving out any credential because anyone using the environment can read them. She adds the collector's domain to the allowlist if sessions can't reach it, then sends `@Claude !restart` in the channel.